Is `OfTool` set on this tool union? A request union in the Anthropic Go SDK is a struct with one field per variant, only one of which can be non-zero, so the question comes up when inspecting a value before it goes to the Claude API. One function answers it, and it works for every request field tagged `omitzero` (skipped when zero), not only union variants: `param.IsOmitted(any)`.

```go
tool := anthropic.ToolUnionParam{OfTool: &toolParam} // toolParam is an anthropic.ToolParam
omitted := param.IsOmitted(tool.OfTool)
```